# Design note: delivering Entra ID settings for Claude Desktop on 3P with Microsoft Foundry

**What must reach each device.** In-app Entra ID sign-in, which gives every user a personal identity toward Microsoft Foundry, relies on two managed keys: `inferenceFoundryTenantId` and `inferenceFoundryClientId`. Add `inferenceFoundryAuthFlow` with `browser` or `broker` when the default device-code flow is not wanted.

**What the device itself needs.** Nothing further for device code or browser. The broker flow is different because it signs in through the operating system's native Microsoft identity broker, and every device has to meet that broker's platform requirements.

**Delivery channels.** All three keys can be set in any of these ways.

* *MDM profile.* The in-app configuration window exports a file that MDM deploys.
* *Bootstrap server.* When this server (the one at `bootstrapUrl`) delivers `inferenceFoundryResource`, `inferenceFoundryTenantId` or `inferenceFoundryClientId`, the keys are subject to user consent. Depending on how `bootstrapUrl` arrived on the device, users may get a one-time approval dialog, so rollout instructions should mention it.
* *Enterprise Admin Console.* This channel has an effect beyond the desktop app, described next.

**Effect on Claude Code.** Suppose the configuration is managed from the Enterprise Admin Console and developers sign in to the organization from Claude Code in the terminal. From version 2.1.345 onward, Claude Code signs those developers in with Entra ID as well. It does not do so when the flow is `broker` and the administrator hasn't allowed browser sign-in. Wherever Claude Code performs this sign-in, a developer's own Azure credentials and Microsoft Foundry keys are not what signs model requests.

**Sequencing.** With the console as the channel, finish preparing in-app sign-in to the cloud provider first, and let developers update Claude Code afterward.